One custom tool call at a time is how a Claude Managed Agents client proceeds when the SDK's session tool runner (Python, TypeScript or Go) does the execution. That sequential behavior deserves a second look in sessions that use subagents or async tools. First decide whether your application's tools can run while another call is still in progress. If they can overlap, the value to raise on the runner is `max_concurrent_calls`.